**Are Claude projects any use when an older model gets deprecated?**

Yes. Projects are one of the ways to personalize Claude, and Anthropic lists them among its strategies for adapting to a model transition. A project can include custom instructions for Claude as well as custom context. Together, these can help a new model understand your needs and preferences and adapt to them. Suppose you worked on a long piece of writing with a model that is now deprecated: a project could carry instructions about the tone you want along with context about the work, giving the newer Claude model that information to draw on.